A platform engineer's company already reaches Claude through Amazon Bedrock. His developers on Ubuntu want the graphical app, but they have no claude.ai subscriptions, and he is unsure which setup applies.

The standard sign-in for the Claude desktop app on Linux (beta) matches macOS and Windows: a claude.ai subscription or the organization's SSO. Using the desktop app with a different source of access falls under Claude Desktop on 3P. That covers five options:

- a Claude API key
- Amazon Bedrock
- Google Cloud's Agent Platform
- Microsoft Foundry
- an LLM gateway

Since his team uses Amazon Bedrock, Claude Desktop on 3P is the deployment path he should follow instead of the subscription or SSO sign-in. If that deployment involves proxy servers or custom certificate authorities, those are handled under network configuration.